When a member with a connected Claude account sends Claude Tag (Claude working in Slack) a one-to-one direct message, the work runs on that member's account and uses their personal connectors. A company handling protected health information (PHI) wants all activity in channels instead, since that is where its channel settings and deletion controls take effect. Whichever plan it is on, the fix is switching off `Allow direct messages`, which stops group DMs as well. This step alone doesn't keep members' own connectors out of channels.